**"Step 2 of 4" for a screenplay breakdown**

A film production app has an agent break a screenplay into scenes, props, cast days and a schedule. Producers want a checklist of steps, and it must survive a page reload.

Claude Managed Agents (beta) executes such work as a workflow run, a background program written by the agent, and a run has phases. Progress comes from two event types: `workflow_run.phase_started` and `workflow_run.phase_ended`. After a reload, the app lists the session's past events with both types in the `types` filter, since the stream delivers only new events. It then marks each phase as in progress or finished. Phase names arrive in `workflow_run.created`, as this Python SDK fragment shows:

```python
match event.type:
    case "workflow_run.created":
        for phase in event.phases:
            phase_names[event.workflow_run_id, phase.id] = phase.name
    case "workflow_run.phase_started":
        key = (event.workflow_run_id, event.workflow_run_phase_id)
        print(phase_names.get(key, event.workflow_run_phase_id))
```